**Does the exit condition change once async tools are on?**

A developer who creates a Claude Managed Agents session with `async_tools={"type": "enabled"}` keeps the same condition for leaving the stream loop. An idle other than `requires_action` ends the loop, while a `requires_action` idle means that the client reads on. Breaking at every idle would therefore exit too early. The name for this check is the idle-break gate, and it still holds in sessions with async tools.